# Briefing: Three Guardrails for Zoom Meeting SDK Apps on iOS

**Where they come from.** The anthropics/knowledge-work-plugins GitHub repository contains a Zoom plugin for Claude at `partner-built/zoom-plugin`. Among the examples for its Meeting SDK skill is the iOS Join/Start Pattern, stored at `skills/meeting-sdk/ios/examples/join-start-pattern.md` inside the plugin. That example describes how an iOS app joins a meeting as an attendee and how it starts one as a host, and it closes with three guardrails that apply to both flows.

**Guardrail 1: where the secret lives.** The SDK secret must never be placed in the iOS app bundle, the package in which the app ships. Whether the app is joining or starting a meeting, it gets its signature from the backend. The attendee flow describes that signature as short-lived, and the host flow describes it as role-aware.

**Guardrail 2: when delegates are registered.** Delegates, the objects through which an app receives SDK events, are to be registered first. Meeting transitions are initiated only after that registration is done.

**Guardrail 3: what is saved.** For background recovery, the app should persist state, and it should persist only the minimal amount that recovery needs.

**Questions for a team checking its app:**

- Is the SDK secret absent from the app bundle, with signatures supplied by the backend in both flows?
- Does delegate registration happen before the app initiates any meeting transition?
- Does the app persist the minimal state that it needs for background recovery?